**Q: Claude in Microsoft Foundry, want inference kept in the US. Is `inference_geo: "us"` the way?**

Not on that platform. The `inference_geo` request parameter, which picks where model inference runs on the first-party Claude API, is not applicable to Claude in Microsoft Foundry.

Foundry handles this through the deployment type. For deployments hosted on Azure, you can use the US Data Zone Standard deployment type, which keeps inference within the United States. The choice therefore belongs to the deployment and is not a value that you add to individual requests. Keep the hosting condition in mind: the US Data Zone Standard option is for deployments hosted on Azure.